A prompt engineer suspects that the same rules appear both in his agent's long prompt and in a separate instruction file. Cycle 1 of Anthropic's StockPilot workshop (Code with Claude 2026) works through that case. He asks Claude Code where `LEGACY_PROMPT` duplicates `notify-templates/SKILL.md`, a skill file the agent reads on demand, and then "What policy lives in both places?" The suggested decision, made in `agents/starter/agent.py`, is to swap to `SHORT_PROMPT` and enable the `notify-templates` and `weekly-report` skills. He redeploys and verifies with F3, the batch low-stock alerts task:

```bash
uv run deploy starter
uv run evals --agent starter --task F3
```

The weekly report task, R9, also flips with this change, but it takes about 8 minutes, so the workshop says to skip it.